# Briefing: BigCartel Sales & CRO Skills - Automations.app

BigCartel Sales & CRO Skills - Automations.app is a plugin listed in the Claude marketplace on claude.com. CRO is the usual abbreviation for conversion rate optimization, the work of getting more of a shop's visitors to complete a purchase or signup. The plugin audits a Big Cartel shop URL and turns weak traffic, carts or sales into focused conversion tests. It comes with 10 skills and optional Poptin setup guidance.

**Stated scope.** The marketplace listing names eight areas that the plugin helps improve:

- product pages
- mobile navigation
- shipping clarity
- checkout
- limited drops
- discounts
- launch pages
- opt-in signup flows

For measurement, the listing says the plugin tracks orders and profit with "small-shop-friendly scorecards."

**The store-wide audit.** One skill, `audit-big-cartel-store`, takes a shop URL and looks for sales and conversion friction, meaning anything that slows or stops a shopper. It examines five parts of the storefront: home, collection, product, cart and public checkout entry. Its output is a ranked, evidence-backed action list.

**A targeted skill.** Other skills address a single area of the shop. `improve-big-cartel-mobile-navigation` is one example, and it corresponds to the mobile navigation item in the list above. According to the listing, it makes a Big Cartel storefront easier to shop on mobile in three ways: clearer home and category paths, accessible product cards, and nonblocking calls to action. A call to action is a prompt, such as a button, that asks the shopper to take the next step.